A board-game publisher's rulebook agent sits silent after the Ruby client comes back from a crash. The stream is open, past events have been listed, and nothing new arrives.

The thing to look for in Claude Managed Agents is a tool call in the listed history whose `evaluated_permission` is `ask` and which has no confirmation and no result. The live stream carries only events from after it opened, so a reconnecting client finds that call in the history and answers it like any other paused call. With the Anthropic Ruby SDK, where `past` is that event and `approve` is the developer's own check (deny when unattended):

```ruby
client.beta.sessions.events.send_(
  session.id,
  events: [{
    type: "user.tool_confirmation",
    tool_use_id: past.id,
    result: approve(past) ? "allow" : "deny"
  }]
)
```

While tailing, the loop stays open on a `session.status_idle` event whose stop reason is `:requires_action`, and each new paused call is answered at its own event.